Two engineers maintaining a tabletop-game narrator on Claude Fable 5.1 disagree. Their app summarizes old scenes and keeps recent turns verbatim, which invalidates the reasoning in those turns. One wants to remove the `thinking` blocks in code, the other wants the API to discard them, and their lead fears a full rewrite.

Under preserved thinking on the Claude API, a `thinking` block is valid only while the history before it matches what produced it. For client-side compaction that retains turns, stripping thinking and sending `drop_block` are equivalent in effect, since both lose the same reasoning. The strip is explicit and should be deterministic and recorded, whereas `drop_block` is one field.

A rewrite isn't automatically required. Run the current scheme through the eval with `drop_block` set in the eval runner's configuration, record `input_transformations` per response, and compare scores and token usage to see what the scheme costs.